**List Workspaces and the workspace it skips**

List Workspaces returns the workspaces of a Claude Console organization, with one omission: the default workspace is left out unless the call passes `include_default=true`. The default workspace has a `wrkspc_` ID of its own, and that ID appears in `workspace_id` on its rows in the beta Usage and Cost Analytics API. A caller that wants a list matching those rows should send the parameter.